Each month, a financial planner at a media company emails team leads to guess how much of the Claude bill came from coding work and how much from each model, then types the answers into a spreadsheet. On a sales-assisted Claude Enterprise plan, the invoice itself can supply that breakdown. In Organization settings > Billing, a usage invoice may have "View detail" next to it. Clicking it shows usage by product and by model. The detail can also be downloaded as a PDF or a CSV, so the planner can file the PDF or load the CSV into her spreadsheet instead of collecting estimates. This works only where "View detail" appears beside the usage invoice. For questions about usage invoices, she can speak with the company's Anthropic account manager.